"Set a daily reminder" is the first lesson of AI Fluency for Scientists (beta) on Claude Academy, and it takes 2 minutes. The learner picks a time they can keep, 10 minutes that are usually quiet, such as with a first coffee or during an incubation. They then set a weekday reminder to return to the course. A learner who misses a day picks up where they left off.